`_wo_version` arguments control when Anthropic's Terraform provider (beta) sends a new secret. Each one matches a write-only argument, recognizable by a name ending in `_wo`, which is where the secret itself goes. Set the version argument along with the secret, and change it to send a new value. The secret comes from a variable declared with `ephemeral = true`. Write-only secrets need Terraform 1.11 or later.

```hcl
variable "secret" {
  type      = string
  ephemeral = true
}
```